An operations lead at an edtech company worries that upgrading to a newer model in the middle of a semester will take the service offline while students are studying.

Praxis AI's experience speaks to that worry. Praxis runs digital twins of professors, virtual teaching assistants built with Claude in Amazon Bedrock. In Anthropic's case study, CEO David James Clarke IV said, "When new Claude models launch, we can seamlessly switch to them in Bedrock with zero downtime." He also explained why the timing matters to Praxis: "In education, where AI improvements directly impact student outcomes, having day-one access to Claude's latest capabilities is invaluable." The zero-downtime claim is Clarke's description of Praxis's own setup, which includes an LLM switcher that Praxis developed for changing its default model.